Should a document held by a Model Context Protocol (MCP) server be uploaded as a file, or placed straight into a message? The Anthropic TypeScript SDK allows either, after the connected MCP client reads it with `readResource`. For an upload through `anthropic.files.upload()`, the beta helper is `mcpResourceToFile`. For a message's `content` array, perhaps followed by a text instruction, the beta helper is `mcpResourceToContent`. Here `anthropic` is the SDK client and `mcpClient` is the MCP client.

```typescript
import { mcpResourceToContent, mcpResourceToFile } from "@anthropic-ai/sdk/helpers/beta/mcp";

const notes = await mcpClient.readResource({ uri: "file:///path/to/notes.txt" });

// Upload it as a file
await anthropic.files.upload({ file: mcpResourceToFile(notes) });

// Or build a message's content array
const content = [mcpResourceToContent(notes), { type: "text", text: "List the action items" }];
```